**Our metrics backend doesn't index OpenTelemetry resource attributes. Does that make the Claude apps gateway's custom labels useless to us?**

You can still filter by them. The labels you define under `telemetry.resource_attributes` in `gateway.yaml` are resource attributes, but Claude Code also copies each one onto every metric data point. A label such as `deployment.environment.name: prod` therefore shows up on the data points themselves, and a backend that ignores resource attributes can filter metrics by it.

If you don't want the labels repeated on each data point, the copy can be turned off through Claude Code's metrics cardinality control. The labels reach sessions only when `telemetry.forward_to` and `listen.public_url` are set, and they require Claude Code v2.1.281 or later on every gateway replica.